Redirects count when Claude Managed Agents decides whether a fetch is permitted. If an allowed URL redirects to one that is excluded, `web_fetch` returns an error result, just as it does when the requested URL itself is excluded. Two lists can do the excluding, and either one is enough. Search is held to the same pair: `web_search` returns only results that both allow. One list is the tool's own (`allowed_domains` or `blocked_domains`), and the other is the organization's domain restrictions, when these are set.